The owners of a subtitle-translation studio have not settled which cloud will carry their Claude traffic next year. Their engineer wants to add request-level monitoring now, but not if it is experimental or would have to be rebuilt after a move.

OpenTelemetry tracing in the Anthropic SDK has stable status. It emits a span for each request the SDK sends, and it is stable on seven platforms:

- Claude API
- Amazon Bedrock
- Amazon Bedrock (bedrock-runtime)
- Claude Platform on AWS
- Claude Models on Google Cloud (Anthropic managed)
- Claude Models on Google Cloud (Google managed)
- Microsoft Foundry

Whichever of these the studio picks, the feature is stable there. The engineer installs the latest Anthropic SDK and registers a tracer provider, the OpenTelemetry object that creates spans. The application's own exporter sends the spans to the studio's observability platform.